A platform engineer maintains Linux workstations where some developers installed Claude Code from npm and others use the native build. He wants to know whether commands run in the sandbox are blocked from using unix sockets, and whether the answer depends on how the tool was installed.

As of Claude Code 2.1.92, the Linux sandbox ships a helper called `apply-seccomp` in both npm and native builds. According to the changelog, including this helper restored unix-socket blocking for sandboxed commands.

His practical step is to check versions. On 2.1.92, either kind of build carries `apply-seccomp`, so the install method does not decide whether the helper is shipped. The change is specific to the Linux sandbox and to commands that run inside it.